The code execution tool in the Claude API runs server-side. The API runs every command Claude issues and returns the output to Claude within the same request, so the developer never runs the code or sends `tool_result` blocks (the blocks that return a tool's output to Claude) for these calls. One exception to the timing applies when Claude also calls a client tool: the code execution result then arrives in a later response.